A `client.messages.create()` call in the Anthropic TypeScript SDK loses its `model` and `messages` if the whole body is swapped out, and the `body` request option does exactly that. Nothing is merged. A method's own query parameters disappear in the same way once the `query` request option is set, so they have to be included again alongside your additions. Both options are passed in a call's last argument, for example `{ query: { baz: "value" } }`.